**Task hooks that fire every time**

Someone who wants a Claude Code hook to react to only some tasks cannot narrow it with a `matcher` value. Each task creation triggers the creation hook, and each completion triggers the completion hook, with no matcher filtering in between. A handler can still inspect the JSON input it receives, for example `task_subject`, and decide what to do. The events that behave this way are `TaskCreated` and `TaskCompleted`, neither of which supports matchers.